Usage credits on Claude Pro, Max, and Ultra plans, which pay for use beyond a plan's included limits, are charged separately from the subscription. They appear on the bill as additional charges. Billing follows standard API rates, which are listed on the Claude pricing page at claude.com/pricing#api. Prices and plans are subject to change at Anthropic's discretion.